**An MCP server choice that Claude Code records for the project**

Switching off an MCP server from a TypeScript Agent SDK query can do more than change the current session. For three server types, stdio, SSE, and HTTP, the choice is also stored by Claude Code for the project, in addition to the server being disconnected and its tools dropped. Keep this in mind when your code disables one of these servers through the `Query` object's `toggleMcpServer()` method.